**`between_tools` worked nicely on Claude Sonnet 5.5, so I made it our default for all Claude models. Why do the others reject it?**

Claude Sonnet 5.5 is the only model that accepts the `"between_tools"` thinking type, which is its way of turning thinking off. Other models on the Claude API answer with a 400 `invalid_request_error` such as:

```text
"thinking.type.between_tools" is not supported for this model.
```

Send each model a thinking type that it accepts. Claude Haiku 5.5 and Claude Opus 5, for instance, turn thinking off with `{"type": "disabled"}` at `high` effort or lower. Claude Sonnet 5.6 always thinks, so for that model leave out `thinking` and lower the effort level.